**What per-person detail does Enterprise analytics return?**

*I'm designing a dashboard for our Claude Enterprise org and want a row per employee per day. What kinds of activity can the Claude Enterprise Analytics API give me at that level?*

Its user activity data matches that layout, since it provides daily metrics for each user. The coverage breaks down by product:

* **Chat:** conversations, messages, projects, files, and artifacts.
* **Claude Code:** sessions, commits, pull requests, lines of code, and tool actions.
* **Chat and Cowork unified:** chat activity and Cowork sessions. This is the experience that brings Cowork's features into claude.ai chat.

Other Claude products are included as well. You fetch the data with an Analytics API key, and the API reference has the exact response schema for mapping your columns.